**Plugins API availability**

The Plugins API, a part of the Claude API, is available to Claude Enterprise organizations only. Two kinds of organization do not have it: Claude Platform (Claude Console) organizations, and organizations with HIPAA readiness enabled. The restriction covers Update Plugin Marketplace (`POST /v1/organizations/plugin_marketplaces/{marketplace_id}`), the method that sets the default installation setting of one of the organization's own plugin marketplaces.